Who decides where one citable piece ends and the next begins, you or the Claude API? It depends on how the material is sent. Hand over a PDF or plain text, and by default the API breaks it into sentences for you. Supply your own content blocks in the third supported format, and they are used unchanged, without additional splitting. That third format is the custom content document, and all three work with the citations feature.